**The server Helm chart and HashiCorp Vault logins**

The server Helm chart for self-hosted Claude Managed Agents gives the server's pods no service account token. HashiCorp Vault's `kubernetes` login therefore doesn't work with the chart, while `approle` does. Store the AppRole secret ID in a Secret in the server's namespace, and name that Secret in `server.extensionFiles.secretName`. The chart mounts every key of the Secret as a file under `/run/cma-server/extension-files/`. With a key named `secret-id`, the `secret_store` setting becomes:

```yaml
approle:
  role_id: <role-id>
  secret_id_file: /run/cma-server/extension-files/secret-id
```